Range within one model family decided which models would power the agents of the cyber defense company Vega. Eli Rozen, its CTO, said that Claude lets the company stay in a single family while applying the right level of intelligence where needed across Haiku, Sonnet and Opus. The method started at the top: the most capable Claude model set the accuracy baseline, after which Vega tuned for cost and efficiency while keeping quality intact.